**Q: Quick check: the Code w/ Claude 2026 session on routines pointed people to `/schedule` for their first one, right?**

Yes. The description of "Stop babysitting your agents," a Code w/ Claude 2026 session, said attendees would leave one `/schedule` command away from their first Claude Code routine. A routine, by the same description, turns Claude Code into a proactive teammate that reads the developer's repo and opens a pull request before the developer's laptop is open. The promise was that after watching a routine get built and learning the trigger, context and steering decisions behind one, an attendee would have only that single `/schedule` command left between them and a first routine of their own.